When automation runs on a platform that has an identity provider and needs token-based admin access to a Claude Console organization, signing in through the `ant` CLI is the wrong tool, because that path serves a human at a terminal. An admin instead sets up a federation rule granting the `org:admin` scope, and the job obtains its short-lived token that way. Claude Platform calls this mechanism Workload Identity Federation, abbreviated WIF.